`require "anthropic"` loads the Anthropic Ruby SDK once `gem install anthropic` has been run. From there, `Anthropic::Client.new` builds a Claude API client and `client.messages.create` sends a request. The call takes `model:` as a Symbol, `max_tokens:` as a number, and `messages:` as an array of hashes that each have `role:` and `content:`.

```ruby
require "anthropic"

client = Anthropic::Client.new
message = client.messages.create(
  model: :"claude-opus-5-6",
  max_tokens: 16000,
  messages: [{ role: "user", content: "What is the capital of France?" }]
)
```